A Developer API key, the secret created in the Claude Console so that code can call Claude, is one way to authenticate with the Claude API. It is not required in every case, because some authentication methods work without any key. Before creating one, a developer can check whether a method that uses no key suits the integration.